**I do equity research and want Claude to help with more than share prices. What does the Equibles plugin cover?**

Equibles is a plugin listed in the Claude marketplace for stock research on live market data. Its listing names a range of material well beyond quotes: prices, options, financials, filings with line citations, earnings calls, 13F and insider ownership, screens and valuations. For your purposes, that means market data and company documents are both in scope, as is information on who holds a stock. Filings are described as coming with line citations, which point to the lines being cited. All of this is the listing's own description of what Equibles offers.